**Q: I'm new to deploying things. My Claude Agent SDK agent is an internal tool for our small team. Is plain Docker on one machine enough?**

Probably. In the Claude Cookbook's hosting ladder for a Python Claude Agent SDK agent, Docker is tier 1: a container on a machine you control. Docker Compose restarts it, a bind mount keeps the `/data` directory where sessions live, and you operate one Docker host. It suits the dev loop, internal tools, single-tenant apps and cron or batch jobs, provided you can restart it by hand and nobody outside your network calls it. Move up once someone outside that machine needs a URL, or once restarting by hand stops being acceptable. Tier 2 (Modal) and tier 3 (Kubernetes) run the same image.